# Code Review: questions from a new team member

**What is reviewing my pull requests?**
Code Review, a Claude feature for Team and Enterprise plans that works on GitHub repositories. Several agents read your change along with the nearby code. They look for issues such as broken edge cases, logic errors, and security vulnerabilities.

**Who switched it on?**
An Owner or Claude Ship admin of the Claude organization. Setup consists of installing the Claude GitHub App and then choosing the repositories, a review level (how thorough each review is), and when reviews run.

**Where do I see the results?**
On the pull request. Findings arrive as inline comments on the affected lines, ranked by severity, and the review body holds a summary. A check run called **Claude Code Review** also lists them in its details.

**What does a clean result look like?**
The check run's title reads **Code review found no issues**, and a note is posted in place of findings.

**Does that mean my change is safe?**
No. Code Review relies on AI and can overlook bugs, security vulnerabilities, or other issues. Having no findings is not evidence that the code is error-free or secure.

**My side project isn't on a Team or Enterprise plan. Can I still get a review?**
Yes, by a different route. Run the following in your Claude Code session, which works on any plan:

```
/code-review
```